**Pausing is possible for some plugins and not for others**

Two plugins need to come out of use in a Claude Enterprise organization. The first belongs to the organization, so it can be withheld through installation settings and restored later; deleting it would discard those settings too. The second was built by an employee who has since left. The Plugins API cannot suspend it. It can only delete it for good, provided its marketplace is `manual`, which withdraws its shares and makes it disappear for its owner. That delete is `DELETE /v1/organizations/plugins/{plugin_id}`.